# Briefing: Reported Results of Dolly's Claude-Powered Teaching Platform

**Subject.** Dolly, a small education company serving UK teachers, runs its platform on Claude in Amazon Bedrock. All figures below come from Anthropic's customer case study of Dolly.

**Time savings reported**

- Marking time for digital quizzes and assessments fell by 60-70%.
- Each teacher saved 8-10 hours per week across multiple classes.
- Marking quizzes for a class of 30 students, which used to take 1.5 to 2 hours, became instant, and every student received detailed feedback.
- Report writing time dropped by 50% with AI-generated narrative summaries.

**What the platform does.** Before an assignment is generated, Claude-powered agents research the topic and supply sources so that the content can be verified. Teachers can produce differentiated materials, meaning materials pitched at various ability levels, in minutes instead of hours. The system also keeps real-time student reports that draw on AI-analyzed performance data.

**Why quizzes matter.** Owen Morgan, Dolly's co-founder and CTO, said: "What used to take hours now happens in seconds." He described quizzes as fundamental to checking understanding and strengthening recall, and said that the change both saves time and transforms how teachers track and support student progress.

**Who decides.** Control stays with the teacher. Any content or feedback can be edited before students see it, and the teacher always has the final say. Morgan summarized the arrangement this way: "Dolly acts as an assistant, not a replacement."